**Lab exercise: derive a starting task budget from your own agent (Python SDK)**

*Goal.* Produce a first value for `task_budget.total`, the advisory token allowance that Claude paces itself against over a full agentic loop. Task budgets are a Messages API beta that uses the `task-budgets-2026-03-13` header on supported models such as Claude Opus 5.6.

*Why measure.* The right number depends on how much work your loop does today, so a guess or a fixed default is a poor basis.

*Part 1: collect tasks.* Pick a sample that represents what the agent normally handles.

*Part 2: run unbudgeted.* Leave `task_budget` out entirely. Each request follows this pattern:

```python
client = anthropic.Anthropic()

response = client.messages.create(
    model="claude-opus-5-6",
    max_tokens=4096,
    messages=[
        {"role": "user", "content": "Review the codebase and propose a refactor plan."}
    ],
)

print(response.usage.output_tokens)
```

The printed figure includes text, thinking and tool calls for that one request.

*Part 3: total each task.* Add `usage.output_tokens` from every request in the task's loop. Then add the tokens of each tool result that you appended between requests. Record one total per task.

*Part 4: pick a value.* Take the 99th percentile (p99) of the per-task totals as the starting budget.

*Part 5: check the floor.* The API accepts no `total` under 20,000 tokens on any supported model and answers smaller values with a 400 error. If your p99 comes out at 14,000, send at least 20,000. The same rule applies to `taskBudget.total` in Java and PHP and to `TaskBudget.Total` in C# and Go.

*Part 6: observe and adjust.* Rerun the sample with the budget set, note how Claude Opus 5.6's behavior changes, and move the number up or down.

*Write-up question.* By how much would your totals be too low if the tool results were left out?